Which response belongs to which request? Mei-Ling, a data engineer, has been re-sorting her Python fetch results by hand after looping over `asyncio.as_completed(tasks)`.

`asyncio.gather()` suits her batch job better. Claude made the same swap in the Claude Cookbook recipe "Memory & context management with Claude Sonnet 4.6" (published May 22, 2025), which shows a code reviewer built on Claude's memory tool, a file-based store for notes across conversations. Reviewing an async client that fetched many endpoints, Claude replaced `as_completed()` with `gather()` because it returns results in order, handles the concurrency, and is simpler and cleaner for this use case.

```python
tasks = [self.fetch_endpoint(session, endpoint) for endpoint in endpoints]
# gather() returns results in order and handles all concurrency
results = await asyncio.gather(*tasks)
```

That recommendation applied to fetching a batch and returning it. Claude's fallback for progressive updates on the instance still used `as_completed()`, together with an `asyncio.Lock`.